**A planning conversation about OpenTelemetry for two Claude API services**

Priya maintains one service in Python and another in TypeScript, and both call the Claude API. She asked her colleague Tomás how to get traces from them.

"You have two routes," Tomás said. "Claude Platform offers SDK tracing and API tracing. Start with `https://platform.claude.com/docs/en/manage-claude/opentelemetry.md`, because it sets their coverage side by side. It has example traces too, plus the content modes, the limits and the token counting rules."

"Suppose I go through the SDK. Is that one setup for both services?"

"It's done per language. You'd look up the install command for each one and set up a tracer provider in each. After that, SDK options and environment variables control it. The page is `https://platform.claude.com/docs/en/manage-claude/opentelemetry/sdk.md`."

Priya asked what the other route looked like.

"For API tracing you add a telemetry destination and choose which workspaces it applies to. You can do that in the Console, or through the Admin API if you'd rather script it."

"Our services already use `traceparent`. Does that matter?"

"API tracing supports `traceparent` propagation, so read how it works before you design around it. And don't skip the rest of that page. API tracing has its own rules for delivery, its own limits and its own delivery errors." He sent her the link, `https://platform.claude.com/docs/en/manage-claude/opentelemetry/api.md`, and she opened the coverage comparison first.